# Worked example: a Windows user's first week on Claude Enterprise

Marta uses Claude Desktop on Windows. Her company migrated from its cloud provider to Claude Enterprise and kept the provider available.

**Memory.** IT asked users to enable memory first, so before the migration steps she signs in to claude.ai in a browser with her company account and switches memory on. This matters later, since **Notes from Cowork** can go into memory only while memory is on.

**A detached folder.** After signing in, she finds one session without its folder. Her files are in their old location, so she attaches the folder again. Claude refuses it. She asks IT which folders are permitted and moves the files into one of them.

**A silent omission.** She opens a migrated project and hovers over each folder under **Context**. One path includes `cowork-user-files\Projects`, which is inside the Claude app's own data folder. On Windows, Claude drops such a folder from every session in the project with no message. Marta adds the right folder under **Context**, moves the files into it, and removes the wrong one from the project.

**A day on the cloud provider.** She picks **Log out** from the account menu, quits, and reopens Claude. Because she is logged out of Claude Enterprise, it opens with the provider and asks her to sign in there. Her Enterprise work is preserved. She starts two chats and a project.

**Coming back.** She logs out, clicks **Or sign in with Claude.ai** on the welcome screen, and signs in after the restart. The new project is there. For the two chats she clicks **Import…** in **Settings > Privacy > Import**, then clicks **Add to memory** until **Notes from Cowork** no longer shows.